A mobile developer contributing to the Anthropic TypeScript SDK for the first time is about to title his pull request "fixed the timeout thing". He also suspects that his change could break some callers and wants to flag that in the title.

In anthropics/anthropic-sdk-typescript, the `CLAUDE.md` guide says that commit subjects and PR titles follow Conventional Commits, a format that opens with a type such as `feat(scope):`, `fix(scope):`, `chore` or `docs`. A subject in that style looks like this:

```
fix(client): close the socket on timeout
```

Flagging the break in the title isn't his step to take. A `!` or a `BREAKING CHANGE:` footer marks the release as breaking, which means a major version, or a minor one below 1.0. Only a maintainer adds either marker, so he leaves both out of his commit and his title.